When 12–20 social captions are written in a single pass, the tone tends to shift along the way. The first ones keep to the brief's voice markers, the descriptors of tone such as "warm, conversational", and the later ones turn into generic marketing copy. A line like "Elevate your ambiance with our artisanal fragrance collection." at Post 10 is given as a case of corporate drift. Anthropic's Small Business plugin names this problem caption voice drift in the gotchas file for its canva-creator skill, which warns that business owners spot it immediately.